Some Model Context Protocol (MCP) proposals do not wait for a specification release to come into force. Once accepted and implemented, a Process SEP or an Informational SEP is in effect, whenever the specification happens to be published (a SEP is an MCP proposal). MCP extensions have a publication lifecycle of their own to follow. One scheduling rule still covers every SEP type: the Core Maintainer review window, running from 6 months to 2.5 months before a release.